A contracts manager at an engineering firm handles agreements governed by the laws of several countries and is unsure whose holidays affect each cancellation deadline.

For the renewal-tracker skill, in the commercial-legal plugin of Anthropic's claude-for-legal GitHub repository, the contract's governing law decides which holidays roll a cancel-by date back to the prior business day:

- US: federal holidays, plus the state's holidays if a state's law governs
- England & Wales: bank holidays
- Germany: Feiertage, which vary by Bundesland, so Claude is told to ask which one
- Canada: federal plus provincial holidays
- Singapore: public holidays

If the holiday calendar for non-US governing law can't be determined, the skill has Claude flag it: "Governing law is [X] — business-day roll-back uses US federal holidays as a placeholder. Verify against the [jurisdiction] holiday calendar before relying on the effective date."